Cancelling a message batch and deleting one are separate operations in the Anthropic Python SDK, with different HTTP methods, paths and return types. A cancellation is a POST to the batch path with `/cancel` appended, `/v1/messages/batches/{message_batch_id}/cancel`, and the response is a `MessageBatch`. A deletion is a DELETE on `/v1/messages/batches/{message_batch_id}` itself, answered with a `DeletedMessageBatch`. On `client.messages.batches`, the first is named `cancel` and the second `delete`.

```python
client.messages.batches.cancel(message_batch_id)  # POST .../cancel
client.messages.batches.delete(message_batch_id)  # DELETE
```